Whether the developer works on label printing, tracking or returns, her Claude-powered shipping agent keeps scoring worst on questions about one carrier. On top of that, the review note "size limits stated inconsistently" has now shown up in three separate rounds.

Both symptoms point the same way in the `/claude-api hillclimb` workflow, which tunes an app against a fixed eval and sorts leftover failures by root cause once the score stalls. A review finding that recurs across rounds, or one dimension (a language, a provider) that underperforms regardless of the feature being targeted, belongs in the structural bucket. The trouble lies in how the tuned artifact is organized, so the remedy is to reorganize it: consolidate duplicated facts into one table, split a monolith file, or fix the routing. Here, merging the scattered size limits into one table is a sensible first move.